**Checklist for a first Linked billing test run**

Before real customers link, try Linked billing (Claude Platform OAuth, beta) on a test customer, a second Claude organization of your own. Confirm each item.

**1. The test customer has a user profile.** A user profile is the record in your organization that stands for a customer. Linked billing uses one for each Claude organization that will link. A new profile takes a name and a `reference_id`, which is your own ID for the customer. When you already have a profile for the customer and it isn't archived, there is nothing to create.

**2. The profile is billable.** This item applies only if Anthropic has limited your organization to billing customers. In that case, send `"access_type": "passthrough"` when you create the profile, because you can't bill it otherwise. If the profile was created earlier, update its `access_type` instead.

**3. The approver uses the right Claude account.** The person needs the Admin or Billing role in the test organization and, until the app is live, a place on the app's **Test users** list. The approval page asks them to sign in to Claude if needed and lists only the organizations of the signed-in account. If the test organization is missing, check which account is signed in.

**4. The approver selects the intended organization.** The organization that is selected and approved is the one that pays.

**5. The approver expects to set a spend cap.** While the app isn't yet live, approving also requires setting a spend cap for the app.